**Q: We have a meeting tomorrow about our Claude feature missing its response-time and spend targets. The proposal on the table is to assign an engineer to rework the prompt. Is that the obvious call?**

It's one option, but compare it with a model change before committing the engineer. Prompt engineering, meaning revising the prompt to meet your goals, is not the best solution for every unmet success criterion or failing eval (a test against those criteria). Latency and cost are a clear example: choosing a different model can sometimes improve both more easily than editing the prompt can. "Sometimes" matters here, since a switch isn't guaranteed to be the easier route. Bring both options to the meeting and ask which of your targets the prompt really controls.